# An on-call conversation about a bucket stuck in `draining`

Two engineers are retiring an Amazon S3 bucket used as customer-owned storage for Enterprise Frontier Safeguards (EFS, beta), working through the Claude Platform Admin API.

**Mira:** We detached the last workspace days ago, and the status still reads `draining`. Should we wait longer?

**Tom:** Waiting won't change the status. It changes in two cases only: we attach the bucket again, or we delete its External Storage, which is Anthropic's record of the bucket.

**Mira:** I deleted a test record once and it vanished instantly. This delete came back as a 400 with `external_storage_in_use`.

**Tom:** The outcome follows the status. Records in `pending_configuration` or `available` are deleted at once. An `active` one is refused. For `draining`, the first call returns exactly that 400. Get the External Storage and tell me what `status.removal_started` says.

**Mira:** It's `true`.

**Tom:** Then removal has begun and we can't undo it. Resend the delete every few minutes until it succeeds. Had it been `false`, we would follow the instructions in the error's message.

**Mira:** How long is normal?

**Tom:** It can take about 30 minutes. If we're still refused after an hour, we contact our Anthropic account team. Should you see a 503, nothing changed on that call, so try again later.

**Mira:** Can I remove the IAM roles in the meantime?

**Tom:** No. The bucket and Anthropic's access both stay until the delete finishes. If it turns out we can't delete the record, we talk to the account team before removing any access.